`AddTools`, `AddToolParams`, `RemoveTools` and `RemoveToolsByNames` on the Anthropic Go SDK tool runner (beta `inline-tools-2026-09-15`) do not each produce their own message. Everything changed while handling one message is batched into a single system message, in the order the calls were made, and placed right after that turn's tool results. Changes made before the first request follow your first message. Changes made after the final message are never sent. A paused turn (`pause_turn`) or a run that starts by resuming a stopped turn delays the batch.

```go
runner.RemoveToolsByNames("db_query")
runner.AddTools(readFileTool) // same system message, after the removal
```